# Decision guide: does design-space-explore fit the request?

The design-space-explore skill in the Claude for Manufacturing plugin generates batches of CAD variants from an engineer's existing model. Four questions settle whether it suits a given request.

**Does the request sound like a sweep?** The skill is meant for moments when someone says "explore the design space," "generate variants," "try different wall thicknesses," "run a parameter sweep," or "vary this and see what happens."

**Is Autodesk Fusion available?** The skill requires Fusion on the desktop with the document open. It has no other CAD backend and no file-only path. When Fusion is not connected, the skill reports exactly what is needed and does not attempt a degraded run.

**Do the chosen parameters control the shape?** A driving dimension is a parameter whose change regenerates the model's geometry. Before anything else, the skill tells Claude to read the model's parameters and report which ones actually drive geometry. If the engineer wants to vary a parameter that is not a driving dimension, Claude is to stop and say so, since variants generated anyway would silently ignore that parameter. The details of the check are in `reference/parametric-check.md`.

**Is the engineer asking for variants or for an evaluation?** The skill does not run analysis. It produces the variants and a manifest that describes them. An analysis tool or a person then evaluates each variant and returns results, and a separate skill, `trade-study-report`, consumes those results. A request to judge which design performs best therefore needs steps beyond design-space-explore.